**`anthropic-version` on requests without the plugins beta**

The `anthropic-version` header must be present and valid on any Claude Enterprise Plugins API request that does not send the `ce-plugins-2026-09-01` beta. If it is missing or invalid on such a request, the API returns `400`. Requests lacking that beta also receive `400` when they send a beta the API does not recognize, a beta the organization has no access to, or two betas that conflict.